**Q: Which Stripe key for Claude Tag? Can I paste in our main secret key?**

A: Don't use your account's full secret key. For the Claude Tag Stripe connector, create a restricted key in Stripe and give it read-only resource permissions. The connector's purpose is to let Claude answer billing and subscription questions in channels where it is on, and this key becomes Claude's own credential for Stripe. The connect form's field is labeled **Claude's secret key**, but it accepts a restricted key. Stripe's guide to creating the credential is at https://docs.stripe.com/keys, and you should consider connecting test mode first.